**One tool version, two token overheads**

*Our cost model stores one constant per tool version. For `text_editor_20250728` that should be a single number, right?*

A single constant would be wrong for part of your traffic. The additional input tokens needed by Claude's text editor tool depend on the model as well as the version:

| Model group | Additional input tokens |
| --- | --- |
| Claude 4.6 and earlier | 745 |
| Claude 4.7 and later, and Claude Mythos Preview | 974 |

So an identical `text_editor_20250728` definition adds 745 input tokens on Claude Opus 4.6 and 974 on Claude Opus 4.7, a difference of 229 tokens. Key the constant on the model group, and add it to the request's base tokens.